Guaranteeing that one request cannot outlast a fixed time allowance falls to your own code when you bypass the SDK and poll Claude Managed Agents events in Python, since `httpx` and `requests` offer no total wall-clock timeout. The loop has to measure elapsed time and abandon any request that runs over. Measure with `time.monotonic()`, and enforce the cutoff through, for example, `asyncio.wait_for()` around an async `httpx` call or a watchdog thread.